Firing an agent every Friday at 20:00 New York time in Claude Managed Agents (beta) takes a cron string and an IANA timezone name. The string `0 20 * * 5` supplies the minute, hour and day of the week, and `America/New_York` fixes whose clock is meant. A cadence measured in seconds cannot be expressed, because one minute is the finest step. Both values sit in the deployment's `schedule` field, shown here as a Python SDK argument to `client.beta.deployments.create`:

```python
schedule={
    "type": "cron",
    "expression": "0 20 * * 5",
    "timezone": "America/New_York",
},
```